# Worked Example: A Landing Page from Airtable Content

The Airtable connector, listed in the Claude marketplace on claude.com under the tagline "Bring your structured data to Claude", lets data stored in Airtable serve as input to work done in Claude. The listing's own example is building a landing page using content that has been organized in Airtable. The walk-through below matches that task to the connector's tools by their names; the order shown is an illustration, not a prescribed sequence.

1. **Locate the content.** The tools `list_bases` and `search_bases` are the ones for finding a base, and `list_tables_for_base` covers the tables within it.
2. **Check the structure.** For the table holding the page content, `get_table_schema` is the tool named for retrieving its schema.
3. **Read the content.** The records themselves are the subject of `list_records_for_table`.
4. **Build the page.** With the content in the conversation, the user asks Claude to produce the landing page from it.

Every tool used so far belongs to the group for finding and reading data. If the user then wanted to alter something in Airtable, a second group applies: `create_records_for_table` and `update_records_for_table` for records, `create_field` and `update_field` for fields, and `create_table` and `update_table` for tables.

The example is one instance of the connector's general purpose, which is to bring operational data and context from Airtable into the flow of Claude conversations.